**Opening an unapproved Sign in with Claude app to other people**

Opening an OAuth app to other people, in the Sign in with Claude beta, lifts the limit that keeps sign-in within your Claude Console organization. If Anthropic hasn't approved the app yet, the change has a cost: organization members who aren't test users lose sign-in. You can keep up to 10 of them as test users by adding them in the same save that opens the app.